Formatting code automatically, linting it automatically and blocking sensitive files are automatic actions, which Claude Code Setup groups under Hooks. Reviewing a project for security, performance or accessibility is the work of specialized reviewers, which it groups under Subagents. Both are recommendation categories in this Anthropic plugin, stored at `plugins/claude-code-setup` in the GitHub repository anthropics/claude-plugins-official, whose skill analyzes a codebase to suggest Claude Code automations.